**Q: We have one huge game rulebook and hundreds of player questions to send through Claude's Message Batches API. Currently I paste the rulebook into each user message. Is there a better layout?**

Use prompt caching, which Message Batches support. Move the rulebook into a `system` text block, mark that block with `"cache_control": {"type": "ephemeral"}`, and pass the identical `system` value in every request. Only the user message then differs between requests. In Python:

```python
shared_system = [
    {"type": "text", "text": "You answer questions about game rules."},
    {"type": "text", "text": rulebook_text, "cache_control": {"type": "ephemeral"}}
]

params = MessageCreateParamsNonStreaming(
    model="claude-opus-5-6",
    max_tokens=16000,
    system=shared_system,
    messages=[{"role": "user", "content": question}]
)
```

Build `shared_system` once, outside the loop over questions, so that each request reuses the same value.